**Q: The first request in my app is slow because Claude Code has to start up. Can the TypeScript Agent SDK get that done before the user types anything?**

Yes, that is the job of `startup()` in `@anthropic-ai/claude-agent-sdk`. It pre-warms the Claude Code CLI subprocess: it spawns the process and finishes the initialize handshake while you still have no prompt. You get back a `WarmQuery` handle, which takes a prompt later and writes it to the process that is already ready. As a result, the first query doesn't pay for subprocess spawn and initialization inline.

```typescript
import { startup } from "@anthropic-ai/claude-agent-sdk";

const warm = await startup();
// later
for await (const message of warm.query("What files are here?")) {
  console.log(message);
}
```

If the session's working directory isn't known yet, use the alpha `prewarm()` function (v0.3.282 or later) instead.